**Q: I'm new to this. I finally worked out how our project's builds run. Am I right that those commands belong in CLAUDE.md?**

You are. Discovered commands and workflows are the first kind of content that the claude-md-improver skill, from Anthropic's CLAUDE.md Management plugin, recommends adding in its update guidelines. The reason given is that recording them "Saves future sessions from discovering these again." The guidelines illustrate this with a Build section that lists each command beside a short note on what it does:

```markdown
## Build

`npm run build:prod` - Full production build with optimization
`npm run build:dev` - Fast dev build (no minification)
```

Those two commands are an example, so list your own project's commands in the same shape. The skill's validation checklist also asks that commands are tested and work.